Crane-log summarizers at a container port run at two terminals, and each terminal operates its own SPIRE trust domain. A developer adding the second terminal to the Claude API duplicates the first terminal's access rule, changes the SPIFFE ID, and wonders whether the rest can stay as it is.

The `issuer_id` field has to change as well. In Workload Identity Federation, a federation issuer tells Anthropic where a trust domain's signing keys come from, and a federation rule points to one issuer through its `fdis_...` ID. Every SPIRE trust domain has its own signing keys and its own OIDC Discovery Provider, the helper that publishes those keys. The developer registers the second terminal's trust domain as a separate federation issuer, then binds the new rule to it, so that each rule is tied to the issuer that owns the SPIFFE IDs it matches.